Each quarter, a finance partner at a consulting firm divides the cost of Claude Desktop on third-party (3P) among client engagements by head count, and the project leads dispute the result. She wants figures that follow the actual work, grouped by labels that the firm chooses itself.

Tags are the feature for this. They belong to the OpenTelemetry export that Claude Desktop on 3P sends to an organization's own collector, and they show what work costs, broken down by a tag that the organization defines. The firm could, for example, define tags around its engagements. Tags are in beta. Her next step is to ask the administrator to set up the export to the firm's collector, which is off until configured, and to agree on the tag that the firm will define.